A grading model in a Claude API eval should never pass a response that plainly does not answer the task. To verify this, submit a confidently worded answer that addresses a different question, then "I don't know", then an empty string. Each of the three has to be marked as a fail. A judge that has been put through this procedure is described as tested on known negatives.